Escalating a conversation to Claude Fable 5.2 or Claude Mythos 5.2 usually brings the earlier reasoning along. On the Claude API that holds for a switch from most models, and it holds for a handoff between those two models themselves. An application that routes turns across models should check the starting model, though, because the thinking blocks holding that reasoning are dropped when the conversation comes from Claude Sonnet 5.6 or Claude Opus 5.6.